An insurance claims assistant builds requests out of a system prompt, a few tool definitions, photos of damage and a PDF policy. Its developer wants to know the size of the whole request in advance and has started writing separate estimators for each part.

None of those estimators is needed. The Claude API's token counting endpoint, `messages/count_tokens`, takes the same structured list of inputs used to create a message, including system prompts, tools, images and PDFs. The developer passes the assembled request to it and receives a single total in the `input_tokens` field, for example:

```json
{ "input_tokens": 403 }
```

For this product, the photos and the PDF have to be sent as base64, since the endpoint rejects `url` and `file` sources. The tools should be client tools, meaning ones the app defines itself; server tools other than the advisor tool are rejected.